During code review, a reviewer sees a colleague's quick pattern match that pulls allow and deny verdicts out of sandbox log lines. He asks whether the program being watched could influence what that pattern reads.

With NVIDIA OpenShell's OCSF shorthand, the one-line text form of its audit events, it can. According to the ISSUES.md of the openshell-policy reference in anthropics/claude-quickstarts, written against OpenShell 0.1.2, the shorthand interleaves text that the sandboxed program chooses (binary path, host, request path) with the supervisor's verdict. Any consumer that turns those lines into evidence has to defend against injected text. The reference's own parser, `src/agentpolicy/shorthand.py`, does so. The file also notes that structured fields, ideally the event's full OCSF JSON, would remove the need, which is the fix it asks OpenShell's maintainers for.